# Troubleshooting: a Bash command is blocked although Bash is in `allowed_tools`

**Applies to:** Claude Agent SDK for Python, in applications that use `ClaudeSDKClient` with hooks.

**Symptom.** The options set `allowed_tools=["Bash"]`, and `echo 'Hello from hooks example!'` runs. A request to run `./foo.sh --help` is blocked.

**Cause.** `allowed_tools` is a permission allowlist that auto-approves the tools it lists, yet a `PreToolUse` hook can still deny an individual call. A hook is your own Python function, which the Claude Code application invokes. A callback like this one produces exactly the symptom above:

```python
async def check_bash_command(input_data, tool_use_id, context):
    tool_name = input_data["tool_name"]
    tool_input = input_data["tool_input"]
    if tool_name != "Bash":
        return {}
    command = tool_input.get("command", "")
    block_patterns = ["foo.sh"]
    for pattern in block_patterns:
        if pattern in command:
            return {
                "hookSpecificOutput": {
                    "hookEventName": "PreToolUse",
                    "permissionDecision": "deny",
                    "permissionDecisionReason": f"Command contains invalid pattern: {pattern}",
                }
            }
    return {}
```

**Diagnosis.**

1. Search your code for async functions that take the three hook parameters `input_data`, `tool_use_id` and `context`.
2. See what each one inspects. The tool's name arrives in `input_data["tool_name"]` and its arguments in `input_data["tool_input"]`, where Bash puts the command under `"command"`.
3. Find the branches that return `"permissionDecision": "deny"` inside `hookSpecificOutput`. The `permissionDecisionReason` string next to it states why the call is refused.

**Resolution.** If the block is intended, nothing is wrong: the hook stops `foo.sh` commands and leaves safe Bash commands running. If the command should run, change the hook so that it returns an empty dict `{}` for it, which is the return value for a call that the hook doesn't block. Here that means removing `foo.sh` from `block_patterns`. Note that the test is a substring match, so any command containing that text is denied.